"Edit with Claude" is a Claude Cowork control for changing a draft in place. It applies when Claude drafts a Markdown document. The user highlights the text to be changed, clicks "Edit with Claude" and types the request. Claude then makes the edit right where the text was marked, so the user has no need to describe the section in the task thread.